A policy analyst has a dozen statements in a briefing and worries about different failures: one may not match its source, two may conflict, and another may depend on a date. She wants each statement returned with a judgment and supporting text.

The Vouch plugin's vouch-adversary verifies a list of claim objects against one or more verification modes. There are four modes: `source`, `contradiction`, `cross_reference` and `temporal`, and more than one can be applied to the same list.

The result is the same claim list she supplied, now with verdicts, `confidence_delta` and quotes attached, so her original statements stay in place alongside the findings. Within Vouch, vouch-run can optionally call vouch-adversary on Claim objects, and vouch-verify runs the adversary standalone on a JSON file of claims.